**Exercise sheet: two Launch stage assignments from the Founder's Playbook**

Anthropic's Founder's Playbook for building an AI-native startup sets exercises for founders in the Launch stage, the post-MVP phase aimed at repeatable growth. The two below each hand work from one form of Claude to another.

**Exercise A: security and compliance (Claude Code, then Claude)**

1. Run a Claude Code security and compliance scan against the specific frameworks your target market requires.
2. Feed the output to Claude.
3. Ask Claude for two deliverables. The first is a prioritized security remediation sequence. The second is a list of the documentation and controls you will need to produce to satisfy a compliance review from a prospective enterprise buyer.

The playbook adds a note for founders nearing enterprise contracts or international markets: at this stage the Claude Code security scan can also help them get ready for an independent security assessment.

**Exercise B: product management (Claude, then Claude Cowork)**

1. Ask Claude to design a lightweight product management operating system with four parts: a defined sprint cadence, a minimum spec template, a bug triage decision tree, and a weekly metrics brief that pulls from your actual data sources.
2. Set up Claude Cowork to implement and run the system's recurring operational elements, like scheduling, routing and report compilation, so that they happen on schedule without you.

Claude's position differs between the two. In Exercise A it receives scan output and turns it into a plan, while in Exercise B it produces the design first and Claude Cowork then operates it.